The revised intake interview is a step for organizations that applied to host fellows in Claude Corps Cohort 2. It was scheduled to open on October 12, with a due date of October 23. Anthropic, CodePath and Social Finance address it in the webinar "Claude Corps Cohort 2: How to Become a Host Organization", which explains who should complete the interview, what it covers, and how to prepare before it opens.